Key rotation, upgrades, cluster-specific setup, and the preflight check for self-hosted Claude Managed Agents (beta) sandboxes on Kubernetes are all explained in one install guide on GitHub, at `sandboxes/kubernetes/README.md` in `anthropics/anthropic-cli`. The preflight check comes after installation. The installation itself reads your saved `cma-values.yaml` and pulls the `cma-sandboxes` chart:

```bash
helm install cma \
  oci://us-docker.pkg.dev/anthropic-public-registry/sandboxes/charts/cma-sandboxes \
  --version 0.1.2 \
  --namespace cma \
  -f cma-values.yaml \
  --wait
```